**Best practice on my team has always been to force periodic check-ins from long-running agents. Does Claude Opus 4.8 still need that?**

Test it without them. Throughout long agentic traces, Claude Opus 4.8 gives users updates that are more regular and of higher quality. If your harness carries scaffolding such as "After every 3 tool calls, summarize progress", try taking it out and look at what the model writes unprompted.

The result may still miss your needs in length or content. In that case, describe explicitly in the prompt what a user-facing update should look like, and supply examples of good ones for Claude Opus 4.8 to follow.